Priya maintains internal tooling at a logistics firm. She is building her first Claude Code plugin and wants it to include a helper that works through multi-step jobs on its own, but she doesn't know how to lay out the file or how Claude decides when to use it.

The agent-development skill (version 0.1.0) covers these questions. It is one of seven skills in the plugin-dev toolkit, found in Anthropic's GitHub repository anthropics/claude-plugins-official. It gives guidance on agent structure, system prompts, triggering conditions and best practices for agents in Claude Code plugins.

The skill's own description lists the requests that are meant to trigger it, including "create an agent", "add an agent", "write a subagent", "agent frontmatter", "agent tools" and "agent colors". Priya can phrase her request in those words, for example by asking to "create an agent" for her plugin.